Handing work to software that acts first made Priyanka uneasy. She manages a small import business and does not want an assistant moving ahead in ways she never agreed to. Her question was what levers she would keep.

For Claude Duet, Anthropic's app in which Claude is a proactive agent that comes to the user first, Anthropic names three ways users stay in control: decision cards, standing rules and browser handoff. Anthropic put them on the agenda of its "Meet Claude Duet" webinar, scheduled for Dec 17, 2026, under the heading of how users stay in control. Since the app is designed to keep work moving without constant prompting, these three features are the ones Priyanka would examine when judging whether she could steer it.